**There's an Ultracode toggle in my VS Code model picker. What happens if I flip it?**

**Ultracode** is a switch in the model picker of the Claude Code VS Code extension. With it turned on, Claude plans a multi-agent workflow for each substantive task in the current session.

Two conditions apply. The picker has the switch only when the model supports it, and Ultracode requires dynamic workflows.

To reach the switch, open the model picker by clicking the current model's name at the bottom of the prompt box, or by typing `/model` there. Its effect covers the session in which you turn it on.